# Where the Claude apps gateway gets its users, and how fast changes arrive

The Claude apps gateway is configured by one file, `gateway.yaml`. Its `managed` block holds policies that give developers settings according to their identity provider (IdP) group or email domain. The gateway stores no list of users. For each request it inspects the user's IdP token, reads group membership from the `groups` claim, and evaluates the policies against that claim. An admin therefore has no roster to browse and no accounts to create ahead of time. The gateway also has no SCIM endpoint, since SCIM would have nothing to sync into. Users and groups are managed in the IdP.

Access can change in two places, and each has its own delay.

**Editing a policy.** After an admin edits a policy and redeploys the gateway, connected Claude Code clients pick up the change on their next managed-settings poll, within an hour. Changes that apply only at the next launch are the exception.

**Moving a user between groups.** A new group changes which policy matches the user at the next silent refresh, which happens within `session.ttl_hours`, a setting in the `session` section that governs the bearer tokens the gateway mints. A Claude Code session that is already running receives the new policy's permission rules on its next managed-settings poll, up to an hour after that refresh.

Claude Desktop follows a schedule of its own.

A token may list several groups, so the policy mode matters. The default, `first_match`, selects only the first matching policy and merges it onto the `match: {}` catch-all, the policy that matches every authenticated user. Setting `policy_mode: layered` beside `policies` applies every matching policy, down to the first `match: {}` one, and needs Claude Code v2.1.316 or later on every gateway replica.